Lucia is building a directory so that colleagues can browse and find the many Model Context Protocol (MCP) servers they might connect to. She has ideas about categories and about which fields each listing should carry, and she needs to know where to send them.

The right destination is the Registry WG (working group), which owns server discovery and registry schema decisions. The Skills Over MCP WG contributes skill-distribution requirements to that work.

She might be tempted by the MCP Progressive Disclosure Working Group, since it deals with organizing things, but organizing MCP servers is beyond its scope. That group looks at MCP primitives (Tools, Resources, Prompts, Tasks) and how they might be arranged beyond the flat lists the protocol maintains. A question about sorting one server's long tool list fits there, while Lucia's question about finding and cataloguing servers belongs to the Registry WG.